**I opened with a gigantic prompt and hit "Prompt is too long". Does Claude Code lose that first message?**

*I pasted a huge spec as my very first message, and it makes up most of the session. When Claude Code recovers from the error by summarizing, is my spec part of the summary?*

On Claude Code 2.1.281 (September 23, 2026) or later, it is summarized. That release improved "Prompt is too long" recovery for sessions dominated by one very large first prompt. Before the change, such a prompt was left out of the summary. With 2.1.281, Claude Code summarized that prompt on its own instead.

What carries forward from that step is a summary of the first prompt. If you aren't sure which behavior your install has, `claude --version` prints the version.